**Diagrams, mockups and summaries in enterprise workflows**

Large projects can make other models time out or lag, in the experience of one team that compared them with Claude. The same team watched Claude produce structured outputs, including diagrams, mockups and summaries, and interpret them as well. That team works at Workato, the agentic orchestration company, and its account is part of the explanation for choosing Claude in Anthropic's case study, where no particular model version is attached to it.